**Repeated emphasis as a signal in Claude Code**

Making an instruction in `CLAUDE.md` more and more forceful, only to see Claude overlook it again, indicates that the instruction sits in the wrong place. Stronger wording still leaves the choice with the model, so the rule should become a hook, which Claude Code applies deterministically. A check in the other direction is useful too: anything enforced by a hook that is only a preference is better removed and left to Claude.